**Is there an event for taking back a setup step after assigning it to someone in Claude Enterprise?**

The activity type for that is `admin_setup_checklist_step_delegation_cancelled`. The Compliance API feed at `GET /v1/compliance/activities` uses it to record that the delegation of a Claude Enterprise admin setup checklist step was cancelled, and its `step` string names the step whose delegation ended.

Its counterpart is `admin_setup_checklist_step_delegated`, which records the handoff and has a `step` field as well. You can request both types together:

```
GET /v1/compliance/activities?activity_types[]=admin_setup_checklist_step_delegated&activity_types[]=admin_setup_checklist_step_delegation_cancelled
```